To get Claude Desktop fixes earlier than the default Stable channel delivers them, a user changes one setting. In the desktop app's settings, the user goes to the System page, opens the Release channel menu and selects the opt-in channel. Anthropic, which announced the option on November 17, 2026, cautions that the resulting builds can be less reliable. The menu choice is named Latest.